Anthropic's text watermark, found in text generated by supported Claude models, is explained in two external articles with separate jobs. The support article "How Claude marks AI-generated content," at https://support.claude.com/en/articles/16266773-how-claude-marks-ai-generated-content, lists the models and platforms the watermark covers. The post "How Claude's text watermark works," at https://www.anthropic.com/news/claude-text-watermark, supplies the background.